Your Anthropic account representative and Anthropic support (https://support.claude.com) are the two places to report a bad signature from the beta Access Transparency transparency log, and either one will do. The trigger is a checkpoint, meaning the log's signed commitment to its entries, that fails the signature check while you verify your log. Whichever key is involved, treat that outcome as a verification failure.